**Pinning `system` and `tools` per running conversation**

`system` and `tools` should stay, for each running conversation on a Claude model with preserved thinking, at the values of that conversation's last successful request. Its newest thinking was produced after that version, so returning to an earlier version would make the thinking invalid. An application release that edits the system prompt or tools counts as a change to conversations in progress, and the fix that makes your code append-only can count too. Safety-related changes are the exception to waiting: deliver them to running conversations by appending a `tool_removal` block or a system message.